**Hey all, I learn best from real files. Is there a sample Agent Skill, frontmatter included, where the main file is mostly an overview with links?**

Yes. Anthropic calls this pattern "high-level guide with references" and illustrates it with a PDF Skill. Its `SKILL.md` opens with this YAML frontmatter, which says both what the Skill does and when to use it:

```yaml
---
name: pdf-processing
description: Extracts text and tables from PDF files, fills forms, and merges documents. Use when working with PDF files or when the user mentions PDFs, forms, or document extraction.
---
```

The body has a brief "Quick start" followed by a list of links:

```markdown
## Advanced features

**Form filling**: See [FORMS.md](FORMS.md) for complete guide
**API reference**: See [REFERENCE.md](REFERENCE.md) for all methods
**Examples**: See [EXAMPLES.md](EXAMPLES.md) for common patterns
```

Claude loads each of those three files only when it is needed.